**No SDK on our build image. What must each HTTP request include?**

Q: Our pipeline image has cURL and little else. I want it to register and activate a Google Cloud Storage bucket as customer-owned storage on Claude Platform. What do I send by hand?

A: Three headers go on every one of those Admin API requests for Enterprise Frontier Safeguards (EFS, in beta): the API version, the EFS beta value, and a bearer credential. Add these options to each cURL command:

```bash
-H "anthropic-version: 2026-10-21" \
-H "anthropic-beta: efs-2026-10-01" \
-H "authorization: Bearer $ANTHROPIC_AUTH_TOKEN"
```

`$ANTHROPIC_AUTH_TOKEN` holds an access token with the `org:admin` scope, and the account behind it must have the admin role. The token is short-lived, so have the pipeline obtain a new one when a request returns a 401 error.